An attestation records what someone said about a security control; it is not the result of a check. For that reason the Open Cybersecurity Schema Framework (OCSF) 1.6.0 mapping for the Anthropic Compliance API's `org_security_control_attestation_updated` activity forbids turning `status` into a pass, a fail or a `status_id`. Both values are simply copied: the earlier one from `previous_status` into `unmapped.previous_status`, and the attestation's value, `completed` for instance, from `status` into `entity.data.status`.